**Worked example: giving a team a connector through Okta in Claude**

Suppose a company signs its staff in through Okta and keeps an Okta group for its design team. Okta is the company's identity provider (IdP), the system where its user groups and roles are defined. The admin wants the design team to have an MCP connector in Claude. The tool for this is enterprise-managed authorization, which Anthropic announced in beta on June 18, 2026 as a way for admins to provision MCP connectors across an organization through the identity provider. Okta is the provider it starts with, so this company's setup fits. The example assumes that the company has been given access to the beta.

First, the admin authorizes the connector. This happens once.

Access then comes from the groups and roles that the company already maintains in Okta. Because the designers belong to the existing design group, that membership is what carries the connector to them.

A designer now opens Claude for the first time. The connector is already there on that first login.

One optional setting is left for the admin to consider. Enterprise-managed authorization allows an admin to require that a connector only ever connects through the IdP. If the admin turns on that requirement for this connector, its connections go through Okta alone, and according to Anthropic this keeps personal accounts out of work tools.